`claude_gdrive_integration_updated` is the Claude Compliance API activity type for an update to a Google Drive integration's configuration. It is one of the objects that `GET /v1/compliance/activities` can return in its `data` array. Two fields relate to the integration: `integration_id`, a required string, and `folder_id`, a string that is optional and may be null. A request limited to these updates looks like this:

```
GET /v1/compliance/activities?activity_types[]=claude_gdrive_integration_updated
```